If the Claude Console can't send your OAuth app, or an edit to it, to Anthropic for review, check where your organization's default workspace is located. For Sign in with Claude (beta), a default workspace in the EU rules out review submissions from the Console, and switching to a different workspace doesn't help because reviews can't be sent from any other. The path for an organization with an EU default workspace is to contact Anthropic support.